Replaying a stored Claude conversation under a different account calls for more care than replaying it on a different platform. Some models' thinking blocks, the response blocks holding Claude's reasoning, are usable only by the originating account or a linked account. The platform itself is no barrier, because the `signature` field, which carries the encrypted reasoning that the API verifies and restores, works across platforms.